**Q: Is there a knob on the Claude API that makes one model do less work per task, without switching to a smaller model?**

Yes, the effort parameter. It sets how much the model thinks, how much tool calling it does, and how much it verifies its own work. Levels include `low`, `medium`, `high`, `xhigh`, and `max`.

Turning effort down usually reduces cost per task, and tasks often finish faster too. What you give up is accuracy, and no single figure describes that loss, because it depends on both the task and the model. For example, Claude Opus 5.5 scored 3.4 points lower at `low` than at `medium` on the HLE benchmark but 13.3 points lower on DRACO. Test the levels on your own workload before settling on one.